**Worked Example: Filling In Data and Monitoring Text for a Device Study**

Suppose a team is drafting a device protocol with the clinical-trial-protocol skill from Anthropic's anthropics/life-sciences repository and has not yet chosen an electronic data capture system.

The skill tells Claude to specify the electronic case report form (eCRF) system, such as "Medidata Rave" or "REDCap", or else to state "TBD". Here the draft would read "TBD". It would still describe access by secure web browser and role-based access control. The two timing placeholders need values as well. If the team adopts the skill's examples, data are entered within 3-5 business days of a visit and queries are answered within 5 business days.

The security text is drafted next. It specifies secure password-protected servers, encryption during storage and transmission, unique user IDs, regular automated backups and a disaster recovery plan. It also specifies 21 CFR Part 11 compliant audit trails, which log all entries, modifications and deletions with user ID and timestamp. Physical records are kept in locked storage with restricted access.

In the monitoring text, the draft lists the monitor's tasks alongside source data verification. The monitor reviews the institutional review board (IRB) approval, informed consent forms, the principal investigator's CV, training documentation and the delegation log. Consent and eligibility are verified for a sample of participants. The monitor also confirms that serious adverse events reached the sponsor and the IRB within required timeframes, identifies protocol deviations and reviews data quality. The skill calls for checking drug/device accountability records, which in this study means the device records.

Reporting closes the passage. After each visit the monitor writes a monitoring visit report for the sponsor, the site receives the findings and answers any issues, and corrective actions are followed up.